**Same words, different delivery, different savings**

The maintainers of an open-source database run a Claude Opus 5.6 agent that fixes bugs and spends much of its time on builds and test scripts. They have Anthropic's slow-command reminder, a passage that begins "One of your commands was slow" and asks the model to run independent parts of slow commands at the same time while still running every test. One maintainer wants to paste it into the system prompt.

Sending it as a system message during the conversation works better. Anthropic measured both placements:

| Placement | Average time saved |
| --- | --- |
| System message | about 15 percent |
| System prompt | about 8 percent |

The system-message version kept similar quality and slightly raised cost. Send it whenever a command exceeds 15 seconds, at most once per minute, and leave each reminder in the history.